**When the environment holds both a key and a token in PHP or Ruby**

If an environment offers both an API key and an authentication token, and code passes no credential, the key is chosen. That holds for the PHP and Ruby Claude API clients for API version `2026-10-21`. Ruby's `client.auth_token` then returns `nil`, and PHP's `authToken` property stays empty. Each process reports the situation a single time, Ruby on standard error via `Kernel#warn` and PHP via `error_log()`, so a PHP web server logs it on every request. Remove the unneeded variable to silence the line, which reads `Anthropic: ANTHROPIC_API_KEY and ANTHROPIC_AUTH_TOKEN are both set. Using ANTHROPIC_API_KEY.`